**Message threads**

Message threads on the Claude API hold a conversation on the server so the client doesn't have to send it again with each call. They address a gap left by prompt caching: caching spares the model from reprocessing the prompt's repeated prefix, yet each call still uploads the entire conversation, which the API validates and tokenizes anew. Threads don't cache the prompt, so requests that want caching keep `cache_control` as well.